A hiking-route planner has a dropdown whose first entry reads "Use default model". Selecting it sends an empty value, which the backend serializes as `null`, and the run never starts. The response from Claude Managed Agents (beta) is a 400 error, `agent_model_required`.

The backend creates each session, an agent instance within an environment, through an `agent` object of `type: "agent_with_overrides"`. In that object, `null` is a request to clear a field, and `model` is never clearable because a session always needs a model. Keeping the agent's own model is done by leaving the key out, since omitted fields are inherited from the referenced agent version. A Python fix adds the key only when a model was chosen:

```python
override = {"type": "agent_with_overrides", "id": agent.id}
if chosen_model_id:
    override["model"] = {"id": chosen_model_id}

session = client.beta.sessions.create(
    agent=override,
    environment_id=environment.id,
)
```